**Q: How do I check whether a specific Claude feature falls under Legacy ZDR when I call it through Microsoft Foundry?**

Check three references, since legacy zero data retention (Legacy ZDR) doesn't cover everything:

1. **Anthropic's feature eligibility table.** Legacy ZDR covers the features marked eligible there.
2. **"Feature support on Claude in Microsoft Foundry."** This shows which of those eligible features Foundry offers.
3. **"What Legacy ZDR does not cover."** This lists the exclusions.

All of that assumes Anthropic has enabled Legacy ZDR for your Azure subscription; otherwise it's off. Covered Models are a separate question, as they require 30-day data retention unless your Anthropic account team confirms that you qualify to use them with zero data retention.